A business school student writing a case on how software companies pick an AI supplier wants an example where values were part of the criteria. Asana, the work management company, is one. Anthropic's customer story on Asana says that when choosing a large language model (LLM), Asana needed a provider that shared its commitment to ethics, transparency and trust while also delivering cutting-edge technology. Asana partnered with Anthropic, whose commitment to ethical AI development the story describes as aligned with Asana's vision, and it now uses Claude in Asana AI. Paige Costello, Head of Product for AI at Asana, put the fit this way: "Asana and Anthropic have pursued the same goals since the beginning."